**Two Betas That Widen What Counts as Append-Only**

An integration keeps its reasoning valid on Claude API models with preserved thinking, among them Claude Fable 5.2 and Opus 5.5+, by leaving everything it already sent unchanged. The API compares each replayed `thinking` block with the `system` prompt, tools and messages before it. Some edits gain an append-only form only under a beta.

| Edit | Without a beta | With the beta |
|---|---|---|
| Changing a same-name tool's description or schema | Keep the first-sent bytes for the whole conversation and accept the stale definition, or publish the changed text under a new name | `inline-tools-2026-09-15`: a `tool_addition` carries the new definition |
| Keep-tail compaction | No append-only client-side form | `compact-2026-09-04`: append-only |
| Background compaction | No append-only client-side form | `compact-2026-09-04`: append-only |

Redefining a tool differs from adding or withdrawing one. The latter has its own append-only form, `tool_addition` and `tool_removal`, in which the entry is left in `tools`.

The `compact-2026-09-04` beta is on-demand compaction. A harness that lacks it has two ways to handle a recurring (Tier 3) rewrite such as swapping in a summary. It can send `drop_block` from the swap onward, or it can strip the thinking from the turns it keeps. Simple compaction performed synchronously is the recommended shape in that situation.

`drop_block` is opt-in and acts as a stopgap. It replaces a visible failure with a silent loss of reasoning. Dropped blocks are not billed, but a model such as Claude Fable 5.2 re-creates the reasoning it can no longer read, which can increase output tokens.